**Curl for acking a self-hosted work item on the Claude API? What JSON goes in the body?**

None. Acknowledge Work (beta) is a POST with no body, and the environment and work IDs go in the path:

```bash
curl https://api.anthropic.com/v1/environments/$ENVIRONMENT_ID/work/$WORK_ID/ack \
    -X POST \
    -H 'Content-Length: 0' \
    -H 'anthropic-version: 2026-10-21' \
    -H 'anthropic-beta: managed-agents-2026-04-01' \
    -H "Authorization: Bearer $ANTHROPIC_API_KEY"
```

The request sets `Content-Length: 0`, sends the beta header `managed-agents-2026-04-01`, and passes the API key as a bearer token. The call moves the work item, a unit of work in a self-hosted environment, from `queued` to `starting` and removes it from the queue. The pre-built environment worker in the SDKs and CLI makes this call automatically, so a direct call is not required.